A shared HTTP wrapper sends every Claude request for a crossword-clue generator, and only the calls made for partner newspapers should land on those newspapers' bills. The developer asks whether a preview flag must go on all traffic or just some of it.

Just some. Charging a customer's linked organization is Linked billing, in beta on the Claude API, and its beta header is `user-profiles-billing-2026-10-01`. Only requests that send `billing_policy` need that header, so the wrapper can attach it to the newspaper calls and leave the rest alone. Claude Platform OAuth is a Beta Service: prerelease software whose endpoints, parameters and behavior can change during the beta, and it might not be suitable for production use. Keeping the header and `billing_policy` logic in one place in the wrapper makes later changes easier to absorb.